**The sniffing risk on an unencrypted BLE link to Claude desktop**

Anyone in radio range with a cheap nRF dongle can sniff an unencrypted Bluetooth LE link between a maker device and the Claude desktop app. That matters because the traffic includes transcript snippets and tool-call hints. The desktop app will not refuse such a device: it makes the connection with or without a request for link encryption, and both types are supported. This warning comes from the Hardware Buddy BLE protocol reference, REFERENCE.md in anthropics/claude-desktop-buddy.